Digits and nothing else are allowed in the meeting number given to the Zoom Meeting SDK. A developer checking inputs after a failed join can test that value against the second rule of the Zoom plugin's Meeting SDK Signature Playbook, which reads "`meetingNumber` must be digits only." The Zoom plugin is a partner-built Claude plugin in the GitHub repository anthropics/knowledge-work-plugins, and the constrained input is `meetingNumber`.